An insurance-claims triage agent handles jobs of very different lengths. Most claims take a few tool calls, while a handful take dozens. The developer has recorded token totals per claim and plans to use the average as the allowance for each job.

For a task budget, the better starting value is the 99th percentile (p99) of measured per-task token spend. A task budget is the advisory token allowance that Claude paces against across an agentic loop. It is set in `output_config.task_budget` on the Messages API, in beta, with a supported model such as Claude Opus 5.6 and the `task-budgets-2026-03-13` header.

Sizing should follow the real distribution of task lengths instead of one fixed default, since Claude Opus 5.6 might cut scope or stop early under a budget that is clearly too small. After setting `total` to the p99 figure, the developer checks how behavior changes and adjusts up or down.